Each Monday, an operations coordinator named Ingrid gets a calendar reminder that says "make the weekly summary." She opens Claude Cowork, types much the same request as last week, and dismisses the reminder. The deliverable repeats, and so does the chore of asking for it.

Claude Cowork lets a user schedule a task, which addresses this directly. Scheduling takes a recurring deliverable and puts it on a cadence, meaning a regular rhythm on which the work repeats. Ingrid's weekly summary qualifies because it comes due again and again. She can schedule it as a task in Cowork with a weekly cadence. The Claude Academy course "Introduction to Claude Cowork" lists scheduling a recurring deliverable among the exercises it suggests trying within a week of finishing.